A library's catalog assistant might run quicker on one of several other Claude models. The developer sees two poor options: change only the model name and time whatever happens, or fully rework the codebase once per candidate.

There is a middle path, and it starts from treating a model change on Claude Platform as a migration. Each candidate model can have breaking changes. Before timing a candidate, apply that model's breaking changes in a test runner or behind a flag, so that it runs as it would ship. The candidates can then be compared on an eval in seconds per completed task, with output tokens per task beside them.

The full migration comes later and happens once: it is done for the model that the catalog assistant then moves to. The candidates that lose the comparison need only the test-runner or flagged changes.